**`~/.claude-science` and other Claude Science locations**

`~/.claude-science` is the single folder where the closed Claude Science desktop app keeps its data on macOS and Linux. The Windows equivalent is `%USERPROFILE%\.claude-science`. The program lives elsewhere: on Linux the `claude-science` command installs to `~/.local/bin`, and on Windows the app installs to `%LOCALAPPDATA%\Programs\ClaudeScience`, a folder it adds to the user PATH. Apart from these, the app leaves an existing conda installation, R libraries and shell configuration unmodified.